Two complaints reached Devika, an operations manager at a logistics company, in the same week. One colleague couldn't make sense of how the chat agent's settings fit together. Another had added an extension in the admin settings and found that it never loaded.

The claude-tag-troubleshoot plugin, a Claude Code plugin in Anthropic's anthropics/claude-tag-plugins repository, addresses both. It does two things for @Claude, the agent that responds when tagged `@Claude` in a connected chat surface.

First, it explains the configuration model: agents, agent scopes, identity profiles, connections, GitHub repos and custom instructions. That suits the first colleague, and the `config-guide` skill is the reference for it.

Second, it diagnoses why a plugin or skill configured in admin settings isn't loading, and it tells the user how to fix it. This diagnosis happens from inside a running session. The second colleague would run `/debug-plugins` in such a session.